**`blockedMarketplaces` and `strictKnownMarketplaces`**

`blockedMarketplaces` and `strictKnownMarketplaces` are two managed settings in Claude Code that concern plugin marketplaces. Starting with version 2.1.117, Claude Code enforces both of them during four plugin operations: install, update, refresh and autoupdate. Anthropic's changelog for the tool records this enforcement among the changes of that release.